**New here. For a follow-up question, can I send only the latest message to the Claude API? Repeating the old ones feels wasteful.**

With a plain `client.messages.create` call you have to repeat them. The Claude API is stateless, which means each request contains everything the model gets to see of the conversation. A question like "What's my name?" needs the earlier `user` and `assistant` turns beside it in `messages`. In the TypeScript SDK:

```typescript
const response = await client.messages.create({
  model: "claude-opus-5-6",
  max_tokens: 16000,
  messages: [
    { role: "user", content: "My name is Alice." },
    { role: "assistant", content: "Hello Alice! Nice to meet you." },
    { role: "user", content: "What's my name?" },
  ],
});
```

One exception exists: if you use a message thread, you don't need to resend the full history each time.